**`rule_id` as the path back to a credential**

`rule_id` connects a Claude Tag rule event that names no credential to the `ccr_agent_proxy_rule_created` event with the same value, if the Activity Feed recorded one. That creation event's `injected_credential_id` is the Bundle credential, and a domain entry's event leaves the field unset. The ID may have changed since. When a later `ccr_agent_proxy_credential_rotated` event shows it in `previous_credential_id`, that event's `credential_id` is the new `id`. The Claude Tag API is in beta for Claude Enterprise organizations only.